A plant with no connectors at all can still take a nonconformance through the full corrective-action workflow in the Claude for Manufacturing plugin, working from pasted findings and exported files. If Microsoft 365 or an ERP such as Oracle NetSuite or Infor M3 is connected, those systems are read as well. Saying "run the CAPA chain," "inspection to CAPA," or "take this nonconformance through to an 8D" is the intended way to call up the skill that does this, `inspection-to-capa`.